**Accepting a known reasoning loss from summarization**

Learning that a client-side summarizer invalidates thinking on a model such as Claude Mythos 5.1 does not oblige a team to rebuild it. The team can measure the cost with an eval, write down its decision, and keep summarizing with retained turns or a background swap. The mismatched thinking is then handled explicitly in app code, through a deterministic and recorded strip, or with a single request field set to `drop_block`. Either route gives up identical reasoning under the preserved-thinking check.